**`CLAUDE_CODE_PROCESS_WRAPPER`**

`CLAUDE_CODE_PROCESS_WRAPPER` was added to Claude Code in version 2.1.208, released July 14, 2026. It made agent view and the background service honor a corporate launcher. To do so, it ran every self-spawn, meaning each case in which Claude Code starts another Claude Code process, through a required wrapper executable.